**`ZoomVideoSDKErrors`: share errors and code 7001 (Zoom Video SDK for Linux)**

`ZoomVideoSDKErrors` in the Zoom Video SDK for Linux has five share errors, numbered 6001 to 6005, which begin with `Session_Share_Error` and end with `Session_Share_Internal_Error`. The Zoom plugin's API reference in anthropics/knowledge-work-plugins follows them with one value that stands apart from the share group, `Dont_Support_Multi_Stream_Video_User`, at 7001. It is the last member listed in the enum.

```cpp
// Share errors
ZoomVideoSDKErrors_Session_Share_Error = 6001,
ZoomVideoSDKErrors_Session_Share_Module_Not_Ready = 6002,
ZoomVideoSDKErrors_Session_Share_You_Are_Not_Sharing = 6003,
ZoomVideoSDKErrors_Session_Share_Type_Is_Not_Support = 6004,
ZoomVideoSDKErrors_Session_Share_Internal_Error = 6005,

ZoomVideoSDKErrors_Dont_Support_Multi_Stream_Video_User = 7001,
```